**Questions and answers about the Wyatt plugin for Claude**

*Which plugin links Claude to a Wyatt workspace?*
The plugin is called Wyatt, the same name as the workspace. According to its marketplace listing, it connects Claude to the user's own Wyatt workspace.

*What is the connection for?*
Four areas of work are named in the plugin's description. Once Claude is connected to the workspace, the listing says, it is there to work with "documents, tasks, context, and background agents."

*Is the plugin limited to documents?*
No. Documents come first in the description, but tasks, context and background agents are named alongside them.

*Where is Wyatt listed?*
It appears among the plugins in the Claude marketplace. The address of its page on claude.com is https://claude.com/marketplace/plugins/wyatt.

*Does the Wyatt listing carry any mark from Anthropic?*
Yes. The marketplace page shows Wyatt as "Anthropic verified", and that label sits with the plugin's name and its one-sentence description.